**The Practice setting field**

Practice setting is the first field of the Company Profile, the file of organization facts shared by all Claude for Legal plugins in Anthropic's `claude-for-legal` repository. The template offers four options:

```
**Practice setting:** [Solo/small firm | Midsize/large firm | In-house | Government/legal aid/clinic]
```

Two of the options are law firms divided by size, one is in-house practice, and the last groups government, legal aid and clinic work together.